`anthropic[google_cloud]` installs the Anthropic Python SDK with support for Claude Models on Google Cloud (Anthropic managed). It is distinct from `anthropic[vertex]`, which adds support for Claude Models on Google Cloud (Google managed). Both are pip extras, meaning optional additions requested in brackets after the package name, and each corresponds to one of the two Google Cloud offerings.

```bash
# Anthropic managed
pip install "anthropic[google_cloud]"

# Google managed
pip install "anthropic[vertex]"
```